Execution can go to Sonnet and Haiku while planning and delegation stay with Fable or Opus. When to split work among Claude models this way is a question that Anthropic takes up in its on-demand webinar on Claude Fable 5 and model orchestration patterns. The arrangement appears there under the names advisor strategy and orchestrator strategy, which attendees learn to apply.